Dmitri, who maintains build scripts for a game studio, launched Claude Code and was dropped back at his shell while the interface was still coming up. The exit message had two sentences:

```text
Claude Code exited after an unrecoverable interface error (<error>). It happened while the fullscreen renderer was starting, so the next launch will use the classic renderer (CLAUDE_CODE_DISABLE_ALTERNATE_SCREEN=1 forces that any time).
```

Claude Code's terminal interface has two renderers, classic and fullscreen. The second sentence is added only when the unrecoverable error occurred while the fullscreen renderer was starting. It says the next launch falls back to the classic renderer, although what the next launch actually does depends on how Dmitri turned fullscreen on.

To be sure of getting the classic renderer, he can set `CLAUDE_CODE_DISABLE_ALTERNATE_SCREEN=1`, which forces it at any time. Running `claude --resume` in the same directory picks a conversation back up.